**I've triple-checked the URL for denying a connector request and the Claude API keeps giving me 404. Was the endpoint removed?**

Check your headers before concluding that. Every request to Deny Connector Request (`POST /v1/organizations/connector_requests/{directory_connector_id}/deny`) must include this beta header:

```
anthropic-beta: ce-connectors-2026-09-16
```

When the header is missing, the API returns `404`, exactly as if the endpoint did not exist, so a forgotten header looks just like a wrong path. Add it with that exact value and try again. Keep in mind as well that the Connectors API, which this endpoint belongs to, is in beta and is available only to Claude Enterprise organizations. Claude Platform (Claude Console) organizations and organizations with HIPAA readiness enabled cannot use it.